A teardown script for a hackathon platform first turns Claude off in a Slack channel and then removes the channel. The organization runs under zero data retention, its `POST` requests fail with `403` and `compliance_configuration_restricted`, and the developer fears that old channels are now stuck.

They aren't. Under a restricted compliance configuration such as zero data retention, the Claude Tag API (beta, Claude Enterprise organizations only) refuses every `POST` request but still accepts `DELETE` requests. Such an organization can also remove a channel while Claude is on in it, so the script can drop the first step and go straight to removal.

That exception doesn't extend to other organizations. For them, removing a channel where Claude is on returns `400` with `slack_channel_enabled`, and `enabled` must be set to false first.